Can an automated safety pipeline at Anthropic cause an entry in your Access Transparency feed on Claude Platform? It can when it initiates the preservation of content beyond the standard retention window. Human review usually comes before preservation, but the record is tied to the fact that the content's retention state changed and not to the party responsible. A preservation started by a reviewer and one started by a pipeline therefore both produce an event of the same type on the Compliance API Activity Feed: `cmek_preserve`.